**Q: I got pulled into a meeting partway through setting up the corporate-legal plugin. What happens when I run the interview again?**

That depends on the state of your config file. The cold-start-interview skill in Anthropic's claude-for-legal repository begins with a cold-start check that reads `~/.claude/plugins/config/claude-for-legal/corporate-legal/CLAUDE.md` and distinguishes four cases:

- If the file does not exist, the interview starts.
- If it contains `<!-- SETUP PAUSED AT: -->`, Claude is told to greet you and offer to resume from that section.
- If it has `[PLACEHOLDER]` markers but no pause comment, the template was never completed, and Claude is told to offer a fresh start or to resume where the placeholders begin.
- If it is populated, with no placeholders and no pause comment, setup is skipped unless you give `--redo` or `--module [name]`.